Authentication for the Claude Tag API, the Claude Enterprise beta that manages Claude in Slack, uses an Enterprise Admin API key. The organization's primary owner is the person to ask for one. The key needs the `read:claude_tag` scope, and it also needs `write:claude_tag` if it will make changes. Alongside the key, each request carries `experimental-claude-tag-2026-10-21` in its beta header. The SDK and the `ant` CLI add that header without any extra code.